Analyzing an uploaded data file with Python became a workflow that two Claude Platform betas could support together from May 22, 2025. One feature accepted file uploads that could then be referenced in the Messages API or by the sandbox tool. The other ran Claude's Python code in a secure, sandboxed environment. The upload feature was the Files API, and the sandbox feature was the code execution tool.